**What each phrase does in Claude Tag's alert prompt**

Claude Tag's example alert-investigation prompt, posted as a reply in the alert's Slack thread, contains two phrases with specific jobs:

```text
@Claude investigate this alert: when it started, what changed around then, and what you'd look at first. Post findings here.
```

"When it started, what changed around then" points Claude's work at diagnosis. "Post findings here" keeps the trail in the alert's thread, available to whoever picks the alert up.